A proposal for a major Model Context Protocol (MCP) change can win acceptance before its reference implementation has been completed. MCP has a label for that state: the Specification Enhancement Proposal (SEP) is marked Accepted, meaning accepted and awaiting a reference implementation. Reading Accepted as "finalized" is a mistake, since a finalized SEP with its reference implementation done goes by a different status, Final.